A landscape architect named Tomás has talked through a courtyard redesign with Claude and now needs a proposal that his client and two contractors will read. His question is where that text will end up and how he will get hold of it.

If the claude-docs plugin from Anthropic's anthropics/claude-tag-plugins repository is connected, the proposal goes to Claude Docs. The plugin links Claude to Claude Docs, and what sends a request there is its audience: the document is meant for other people. A spec, a proposal and a write-up of a plan are the examples its README gives for this kind of request.

In practice, Tomás asks Claude for the proposal. Because it is intended for his client and contractors, the request is routed to Claude Docs, and once the draft is done Claude hands Tomás the link to the doc.